A claims operations lead hopes to stop bad bills at the moment they arrive, before any payment goes out, and asks whether an Anthropic tool could sit in that path. The fraud-detection skill in the Claude for Healthcare plugin is not built for that job. Its README says it is "Not a real-time edit engine" and not a pre-pay claims editor.

The skill is a retrospective sweep and a lead generator for a special investigations unit (SIU). It works over a claims extract loaded into `corpus.duckdb` and produces a ranked dashboard and referral packets. Every output is an indicator for human investigation.

The operations lead should route the skill to the investigators. The plugin as a whole is experimental and should not drive coverage decisions without qualified human review.